The Access Transparency transparency log, a beta feature read through Anthropic's Compliance API, lets an organization verify that committed Access Transparency events have not been changed. Anthropic provides it for the customer's information. It is neither designed nor certified to satisfy any security, privacy, or regulatory requirement. Each customer is responsible for determining whether the log fits its own obligations.